**I added a Claude plugin for a product my team uses. Is there another step, or am I finished?**

One step remains: signing in. When a Claude plugin exists for a product you use, it bundles that product's MCP connector with the skills that use it. The connector is the connection that lets Claude read from and act in the product, and the skills are written instructions that Claude loads when a task calls for them. After you add the plugin, open the plugin's page and sign in to its connector from there. You don't have to add the connector as a separate item, because the plugin already includes it.